**Troubleshooting: parsing an XML-tagged sublease summary from Claude (Python)**

This entry covers the pattern in the Claude Cookbook summarization guide, in which Claude writes each section of a sublease summary inside its own tag and a function named `parse_sections_regex` converts the text to a dictionary. The core of that function is:

```python
matches = re.findall(r"<(.*?)>(.*?)</\1>", text, re.DOTALL)
for tag, content in matches:
    parsed_sections[tag] = [item.strip("- ").strip() for item in content.strip().split("\n") if item.strip()]
```

**A `KeyError` appears when reading a section.** Keys are the tag names as written, spaces included, such as "parties involved". Confirm that the result is a dictionary holding the key before you read it, and print what was parsed when it isn't:

```python
if isinstance(parsed_sections, dict) and "parties involved" in parsed_sections:
    for item in parsed_sections["parties involved"]:
        print(f"- {item}")
else:
    print("Error: Parsing failed or 'parties involved' section not found.")
    print("Parsed result:", parsed_sections)
```

**The only key is "summary".** Both wrapper tags reached the parser, so the expression matched them as one large section. The Cookbook prompt says "Do not preamble. Wrap your entire summary in <summary></summary> tags.", and two measures then remove those tags. Passing `stop_sequences=["</summary>"]` to `client.messages.create` trims the closing tag. The line below drops the opening tag and any text ahead of it (`get_text` is the notebook's helper for the reply text):

```python
get_text(response).split("<summary>", 1)[-1].strip()
```

**A field reads "Not specified".** Parsing worked. The prompt directs Claude to use those words for anything the document does not explicitly state. The guide's example, which uses the default `claude-sonnet-5-5` model, shows "Security Deposit: Not specified" under term and rent.